Yuki's comparison script says that a host from her team's allowlist is missing from a newly created traffic policy. Her list mixes capital letters and a Japanese domain name, and it runs to several hundred entries.

Both details affect how the Compliance API reports hosts. In `ccr_agent_proxy_rule_created`, the activity for a new agent proxy rule that governs a session's matching outbound requests, the optional `hosts` array shows host name patterns in canonical form: lowercase, with internationalized names in their ASCII encoding, as in `"api.example.com"` or `"*.example.com"`. Yuki should convert her list to that form before comparing.

The array also includes at most 100 entries. When `hosts_truncated` is `true`, the configured set is larger than what is shown, so an absent host may still be configured. `ports_truncated` flags a capped `ports` list in the same way.